A CTO is deciding whether her team must finish its tool integrations before an AI coding assistant can be useful to them.

Twilio's Michael Carpenter ended up testing that by accident. The MCP server meant to give Claude Code tools for Twilio's APIs was broken for 35 sessions of his Feature Factory project. In that time, he says, they still built 8 validated use cases, documented 31 architectural decisions, created 7 specialized subagents and published an npm package.

Carpenter concluded that Claude Code "isn't a tool executor, but more of a cognitive amplifier." He locates the value in collaboration: thinking, architecture, pattern recognition and reasoning across the entire codebase. He did not dismiss the tools. Once they worked, he says, deep validation caught bugs that manual testing never would have found.